**`user-added`, `user-removed` and `user-updated` (Zoom Video SDK for Web)**

`user-added`, `user-removed` and `user-updated` are the participant events of the Zoom Video SDK for Web. The first signals that a participant joined and the second that one left. The third covers changes such as a new name, mute status or video status. All three deliver an array of participants, so the handlers in the Zoom plugin's event-handling guide loop with `payload.forEach` and read fields like `user.userId` and `user.displayName`.

```javascript
client.on('user-added', (payload) => {
  // payload is array of participants
  payload.forEach(user => {
    console.log('Joined:', user.displayName, 'ID:', user.userId);
    createParticipantUI(user);
  });
});
```